**Q: New to Claude Code. How can I tell whether it has even seen my CLAUDE.md? Is there some way to look at what it's working with?**

A: Run `/context` inside the session. It shows everything occupying the context window for the current session and sorts it by category:

- system prompt
- system tools
- MCP tools
- custom subagents, with the source each one loaded from
- memory files
- skills
- conversation messages

Make it your first step when configuration seems to have no effect, because it confirms whether your `CLAUDE.md`, rules or skill descriptions are present at all. One exception applies: `CLAUDE.md` files in subdirectories load on demand rather than at session start, so they don't appear in that breakdown.